**List Review Cases URL on Claude Platform on AWS**

List Review Cases, the beta endpoint that lists Anthropic's compliance review cases about flagged messages, has its own URL on Claude Platform on AWS. The hostname includes the AWS region, placed between `aws-external-anthropic.` and `.api.aws`. The path, `/v1/compliance/review/cases`, is the same one used on the direct Claude API, and the method is GET.

```
https://aws-external-anthropic.$AWS_REGION.api.aws/v1/compliance/review/cases
```